**The `url` source in preserved thinking conversations**

A `url` source supplies an image or document by link. Once a block has been sent that way in a Claude API conversation with preserved thinking, where replayed `thinking` blocks require an unchanged history, switching it to a different source is itself an edit. Media that later turns will keep referencing should therefore skip `url` and use a `file_id` or base64 from the very first request.